**License of the Anthropic SDK for TypeScript**

The Anthropic SDK for TypeScript (`@anthropic-ai/sdk`) is licensed under the Apache License, Version 2.0. The project previously used the MIT License, and two categories of code remain under it: versions of the SDK that were released before the license change, and third-party contributions that were merged before the change.